Andrew Qu, Vercel's Chief of Software, values skills as an open standard. In his words, "I like that it's open, that anyone can contribute, and that the best ideas win." He argues that letting people submit ideas, rather than closing everything to a single-threaded roadmap, produces new and more ergonomic ways of doing things. His example is URL-based web discovery of skills, an idea published by someone at Cloudflare.